**How long does a refusal at $50 USD last?**

It lasts until the start of the next month in UTC, if your OAuth app isn't live. In Claude Platform OAuth linked billing (beta), a customer's spend cap limits what your app can bill to their organization, and for an app that isn't live the cap tops out at $50 USD. A customer who reaches that amount can't lift the cap any further. For the rest of the month, Claude API requests billed to them return HTTP `402` with `linked_organization_spend_limit_reached`.